Why would "Think the problem through before you answer." do nothing for a Claude Sonnet 5.5 request that ranks a list of items? If the request declares no tools and uses the `between_tools` thinking type, the model never thinks before replying, so the system prompt line is inert and multistep accuracy drops. For a reasoning task with no tools, whether the output is JSON or not, the right Claude API choice is adaptive thinking.